**Case study: a nightly agent that repairs broken documentation links**

A maintainer of an open-source library wants dead links in the project's docs fixed overnight, with a pull request waiting in the morning. Five features of Claude Managed Agents cover the job.

*Starting the work.* Nobody is awake to launch a session, so the maintainer uses a scheduled deployment. This feature runs an agent on a cron schedule, and the agent starts its sessions by itself.

*A place to run.* The session's tools and code execute in a cloud sandbox, an isolated Linux container on Anthropic-managed infrastructure. The link-checking script runs there.

*Reaching the repository.* GitHub access has two parts, and this job needs both. The repository is mounted in the sandbox, which lets the agent work on the documentation files. The GitHub MCP server handles pull requests.

*Defining done.* The maintainer sets an outcome, which is a target result for the session. It comes with a rubric, here with items such as "every changed link resolves" and "no unrelated files are modified". A separate grader uses the rubric to check the agent's work until the target is met.

*Hearing about the result.* The project's small notification service exposes an HTTPS endpoint. Webhooks deliver notifications to that endpoint when events happen in Managed Agents resources, and a change in a session's status is one such event. The service then posts a message to the maintainers' chat so that someone reviews the pull request.